After rewording a tool description, the developer of a board game café's assistant makes the deploy script wait ten minutes. He assumes that a stored index of the tool catalog needs time to refresh somewhere.

The wait serves no purpose. Claude Platform's tool search tool, which lets Claude find and load tools on demand, is a server-side tool run by Anthropic. For each call, the tool definitions in the request are searched in memory, and nothing is stored after the response. A request that carries the new description is searched with the new description.

Data handling for `/v1/messages` requests with the `tool_search` tool is as follows:

| Item | Status |
| --- | --- |
| Zero data retention | Eligible, with restrictions that apply to Covered Models |
| HIPAA | Not eligible |

The developer removes the delay and keeps sending the full `tools` array, current definitions included, on every request.